A cloud administrator runs Claude Code in automated jobs that authenticate through workload identity federation. His federation rule covers both the staging workspace and the production workspace, and he wants the nightly staging job to get a token for staging only.

Claude Code 2.1.141 (May 13, 2026) added an environment variable for this situation:

```
ANTHROPIC_WORKSPACE_ID
```

It scopes the minted token to a specific workspace when the federation rule covers more than one. He sets `ANTHROPIC_WORKSPACE_ID` to identify the staging workspace in the nightly job's environment, and to identify production in the jobs that belong there. The variable is part of workload identity federation, so it matters for jobs that authenticate that way, and those jobs need Claude Code 2.1.141 or later.